**Is there anything in the Zoom plugin for Claude that helps with debugging Zoom Virtual Agent?**

Yes. The Zoom plugin, kept under `partner-built/zoom-plugin` in Anthropic's knowledge-work-plugins GitHub repository, is a Claude plugin for planning, building and debugging Zoom integrations. It includes a virtual-agent skill with a troubleshooting page titled "Common Drift and Breaks". That page covers five Zoom Virtual Agent problems:

1. The SDK is not ready.
2. A campaign is configured but not showing.
3. Subdomain or login failures occur.
4. A script tag loads inconsistently.
5. Deprecated URL commands are still in use.

Each entry is short. It gives a symptom, a cause or a set of checks, and most entries end with a specific fix.